Reviewing a pull request for a real estate agency's Zoom Phone app, a team lead spots a permission string with no ending level on it and suspects a typo. For one endpoint it is correct. The Zoom plugin for Claude, in anthropics/knowledge-work-plugins, keeps a granular scopes reference that maps Zoom API endpoints to OAuth scopes, and for "List user's opt statuses of phone numbers" it shows three:

```
phone:read:sms_campaign_number_opt_status
phone:read:sms_campaign_number_opt_status:admin
phone:read:sms_campaign_number_opt_status:master
```

This is the only endpoint in the reference's SMS Campaign group listed with an unsuffixed scope. Every other SMS Campaign endpoint, including the similarly named "List opt statuses of phone numbers assigned to SMS campaign", has only `:admin` and `:master` variants. The lead can accept the bare scope for the user's opt status call and question it on any other SMS Campaign call.